Fixed fields of a Claude message thread are values that stay identical from the create request through every later request. With threshold compaction (beta), which summarizes the conversation when input tokens reach a trigger, they include the `compact_20260112` edit and two beta headers: `message-threads-2026-08-12` and `compact-2026-01-12`. The edit's `trigger` value counts as well, so choose the threshold before creating the thread. On threads the edit also needs `pause_after_compaction` set to `true` and no `instructions`.